Anthropic's test selection service is sensitive to listener lag, the delay that builds when the listener (which records test results) falls behind and the selector (which picks tests for pull requests) works from old history. Sachin Malhotra wrote in September 2026 that 20 minutes of lag can mean tens of thousands of test updates not applied to the selector. A merged bad change then makes a test fail for everyone else, causing unnecessary investigations. A flaking dependency produces flaky reds that block merges. Fixed or newly added tests don't run until the listener catches up, which risks a regression.